Three weeks into a new job, a software architect inherits a sprawling hotel booking system. She suspects that parts of it never run, she cannot see how the modules connect, and leadership wants to know what to fix first.

Anthropic's code modernization page calls this stage "legacy system analysis" and describes three things teams use Claude Code for. They generate dependency graphs, which show which components rely on which others. They identify dead code, meaning code that is no longer used. And they prioritize refactoring, the restructuring of existing code, using two criteria: code complexity metrics and business impact. Each item matches one of the architect's problems. The graph reveals the connections, the dead code search tests her suspicion, and the ranking gives leadership an order of work that weighs both how complicated a piece is and how much it matters to the business.